Every release day, Tomás works through a handwritten checklist for his team's Node.js MCP server: run the test suite, build, upload to npm, then update the public listing so clients can find the new version. Last month he skipped the tests by accident.

The MCP Registry's example GitHub Actions workflow for an npm-based server does that whole sequence once a version tag such as `v1.0.0` is pushed. It runs the tests, builds the package, publishes the package to npm, and finally publishes the server to the MCP Registry. The matching commands, in order, are:

```bash
npm run test --if-present
npm run build --if-present
npm publish
./mcp-publisher publish
```

The npm step needs an `NPM_TOKEN` secret, and the workflow installs and authenticates `mcp-publisher`, the registry's publishing tool, before the last command. The MCP Registry is currently in preview, so breaking changes or data resets may occur.